**Permanently clearing idle chat, Cowork and Code sessions**

An admin who wants idle chat, Cowork and Code sessions removed from people's devices can have the deletion happen automatically, after a number of days that the admin picks. The files the app stored for those sessions go with them, and the deletion is permanent. Anthropic described this capability on Sep 10, 2026 as session retention, a feature for Claude Desktop on third-party (3P), where the organization configures the provider that handles model inference.